**Telling third-party files from quickstart code in `managed-agents/assistant-ui`**

Anyone sorting out which files of the spreadsheet-analyst chat app in anthropics/claude-quickstarts came from a third party needs five paths. Four of them are directories and one is a single file:

- `components/assistant-ui/`
- `components/ui/`
- `components/icons/`
- `hooks/`
- `lib/utils.ts`

The file `components/NOTICE.md` in the assistant-ui × Claude Managed Agents quickstart (`managed-agents/assistant-ui`) lists these under "Third-party components" and identifies them as the assistant-ui copy-in components, that is, assistant-ui code copied into the app.